Four skills accompany the job of building a Rivet-based Node.js service that handles Zoom webhook events and calls the Zoom REST API. They are rivet-sdk first, then oauth, then rest-api, and finally team-chat. The Zoom plugin for Claude, a partner-built plugin in the anthropics/knowledge-work-plugins GitHub repository, presents this list under the heading "Skill Chain" in its guide named Rivet Event-Driven API Orchestrator.